Seven weeks ago, the founder of a two-person alignment nonprofit applied to Anthropic for free API credits. Nothing has arrived since. She has left the line for API spending blank in her budget, treating the request as still pending.

Under Anthropic's External Researcher Access Program, silence is the answer. Anthropic evaluates submissions on the first Monday of each month and notifies approved applicants promptly after that evaluation. An applicant who has not heard back has not been approved. Anthropic receives thousands of applications monthly and does not send individual responses to unapproved submissions.

A monthly evaluation has passed since she applied, so she should budget without the credits. She can purchase API credits to continue the research. Once significant time has passed since the initial application, she is also welcome to submit a new one with updated information about her work.